Assembled Assist, the support AI agent and copilot that relies on Claude, produced early results for a customer that Anthropic's case study of Assembled identifies only as a leading consumer software company. In its first two weeks with the product, the company saw material improvement in both average handle time per case and CSAT (customer satisfaction score). It planned to automate at least 25% of all support tickets as part of a company-wide growth push.